A married couple hold a joint brokerage account, two retirement accounts and a college fund. They keep asking their planner two things: how they are doing overall, and which account is contributing what.

The performance summary in the client-report skill, from Anthropic's anthropics/financial-services repository, answers with two tables. The household table has three rows: portfolio, benchmark and the +/- difference between them. Its columns are QTD (quarter to date), YTD (year to date), 1-year, 3-year annualized, 5-year annualized and ITD (inception to date) annualized.

The second table breaks results down by account, with columns for account, type, value, QTD, YTD and benchmark, and it closes with a total row. The template's sample rows are Joint Taxable (Brokerage), John IRA (Traditional), Jane Roth (Roth IRA) and 529 Plan (Education). The planner can point to the first table for the overall question and the second for the other.